**Attributing a Bedrock message to an end customer in Python**

For a Claude request on Amazon Bedrock to count toward a specific end customer, that customer's user profile ID has to travel in the request body, at the top level. Python developers on `bedrock-mantle` (Claude in Amazon Bedrock) needn't build the body by hand. Pass the ID as an argument to `messages.create`, and the latest `AnthropicBedrockMantle` client places it in the `user_profile_id` field:

```python
from anthropic import AnthropicBedrockMantle

client = AnthropicBedrockMantle(aws_region="us-east-1")

message = client.messages.create(
    model="anthropic.claude-opus-5-5",
    max_tokens=1024,
    messages=[{"role": "user", "content": "Summarize my open orders."}],
    user_profile_id="uprof_011CZkZCu8hGbp5mYRQgUmz9",
)
```